# Decision Guide: Plugin, Independent Check or Professor?

Students in a law school clinic that uses the legal-clinic plugin from Anthropic's claude-for-legal repository often have to decide where to turn next. The plugin's onboarding skill, `/ramp`, and the one-page reference card generated by `/ramp --card` supply the following answers.

**When a first pass at a task is needed,** use the plugin. The card lists starting points as something Claude can help with.

**When a finished document or an authoritative citation is needed,** do not expect it from the plugin. The card says no to both final work product and authoritative citations.

**When the question turns on a local court's practice,** consult the current local rules. Setup tells the plugin which state the clinic is in, but the skill warns that "local court quirks change," so jurisdiction-specific details call for a second check.

**When an output contains a flag written as `[UNCERTAIN: ...]`,** either research the flagged point or bring it to the professor. The flag marks something the output is unsure of, and the skill describes it as "a prompt to research or ask the professor, not to delete the flag and move on."

**When the question is how the clinic tracks cases or which command to run,** the `/ramp` walkthrough covers it, since procedures and tools are its territory.

**When the question is one of judgment or strategy,** go to the professor. The skill does not replace the professor's orientation. Judgment, strategy and "the things you only learn by watching someone good do it" are left to the professor, whose name appears on the card as the person to ask when stuck.